**Sending progress before an MCP result over HTTP**

A Model Context Protocol (MCP) server on HTTP sometimes has messages like `notifications/progress` or `notifications/message` to send ahead of its final result. SEP-2575 (Final, 2025-06-18) allows this for the response to any request: notifications go first as independent messages, no other message type may do so, and the result comes last. The optional alternative to a lone JSON object that makes this possible is a server-sent events (SSE) stream:

```http
Content-Type: text/event-stream
```

Refer to the current specification for changes after finalization.